**Adding image magnification to your own Claude project**

To let Claude crop and magnify image regions in your Python application, you need two packages: Pillow for the image work and the anthropic SDK, which supplies three types used in annotations.

```python
from anthropic.types import ImageBlockParam, TextBlockParam, ToolParam
```

With those installed, you can lift a single cell out of the Claude Cookbook notebook on giving Claude a zoom tool. That cell carries both the tool schema and its implementation, and the rest of the notebook is not needed for it.